**Decision guide: which Zocks Advisor Intelligence skill fits the question**

Zocks Advisor Intelligence is a Claude marketplace plugin for financial advisors whose skills run only with the Zocks MCP (Model Context Protocol) connection. This guide covers four of its skills. The first thing to settle is whether the question spans several clients or concerns a single household.

**Questions that span several clients**

*"Who am I losing without noticing?"* Choose client-attrition-risk. It searches the advisor's own book for clients who are quietly slipping away. Households that have gone silent past their usual rhythm are ranked, and how they felt last time is one of the ranking factors.

*"Which assets held elsewhere came up in my meetings?"* Choose held-away-radar. Held-away assets sit outside the advisor's management, as with an old 401(k), an outside brokerage account, an inheritance, proceeds from a business sale, real estate or a spouse's assets. The skill turns such opportunities from the advisor's own recent meetings into a ranked pipeline.

**Questions about one household**

*"What should I do next for this family?"* Choose next-best-action. This deep analysis names the single highest-value next action and proves why. The issues it considers include unused tax space, a Roth conversion window that is closing, Social Security, and RMD and IRMAA sequencing. RMD stands for required minimum distribution, and IRMAA for income-related monthly adjustment amount.

*"Where does this family stand, and who belongs to it?"* Choose client-journey. It produces a client-ready Client Journey dossier with a lifecycle timeline of five stages that marks where the family sits today. The dossier also has a relationship tree, which includes beneficiaries the advisor has never met.